A podcast producer wants a removed episode back online. A friend has told him that the reply to a copyright complaint is just paperwork with some boilerplate about courts.

The `/ip-legal:takedown` skill, in the ip-legal plugin of Anthropic's anthropics/claude-for-legal repository, disagrees. It notes that a DMCA counter-notice consents to federal court jurisdiction in the claimant's district, or in a designated district for non-US subscribers. The skill warns: "This is not a formality."

That warning shapes the mode that drafts the §512(g)(3) counter-notice:

```
/ip-legal:takedown --counter
```

Before drafting, the skill confirms that the user is ready for the federal-jurisdiction admission and that an attorney is in the loop. Afterward a loud gate, a checkpoint that precedes any final output, covers that admission and the perjury statement. The skill calls counter-notices the step before litigation.